If requests made with API keys or Claude Tag conversations in Slack are going uninspected by a Claude Enterprise organization's AI security server, check how Inference hooks are scoped. Such traffic has no member behind it, and memberless requests are skipped for as long as **Inspect**, under **Who is inspected** on the Inference hooks settings page, is set to **Only selected roles**.